**How the new version of Claude projects (beta) runs work**

*I've used Claude projects for ages, and to me a project is a folder of separate chats. A colleague says hers is "one conversation" that keeps working after she shuts her laptop. Is she confused?*

She's describing the new version of projects, which is in beta and rolling out in stages. There, a project is a single conversation. You tell Claude what you need whenever it occurs to you, and Claude splits the work into parallel threads that run in the cloud.

Claude keeps you posted on what's finished and what is waiting for your input. Closing your laptop doesn't stop the work, and the threads continue without you. What you're used to, individual chats within a project, is the classic version.